Whenever a crossword-construction agent pauses for approval to use a tool, the puzzle editor's Java app hangs up on it. The loop, resumed after a reconnect, treats every quiet moment as the end of the job.

A Claude Managed Agents session goes idle for different reasons, and the stop reason tells them apart. `requires_action` means the session is waiting on the client, so the loop must keep reading. Only an idle event with another stop reason ends it:

```java
for (var event : stream) {
    if (event.isSessionStatusIdle()) {
        if (!event.asSessionStatusIdle().stopReason().isRequiresAction()) break;
    }
}
```

Here `stream` comes from `client.beta().sessions().events().streamStreaming(session.id())`, and iterating it directly needs Java SDK 3.3.0+. The idle branch is not where approvals belong. Each paused call is answered at that call's own event, such as the one matched by `event.isAgentToolUse()` or `event.isAgentMcpToolUse()`.